Security and vulnerability research in source code is one area where a listed company reports applying Claude, specifically to enhance program analysis. That use is described in an entry tagged Cybersecurity, Data and analytics, and Coding tools in the Powered by Claude directory, Anthropic's curated list on claude.com. The company behind the entry is Trail of Bits.